An earlier MCP handshake and relaxed OAuth sign-in checks are still available in Claude Code 2.1.323, even though the release removed the v1 MCP client. They come from a compatibility mode of the v2 client, so the code that runs is v2 while those two behaviors differ from its normal operation. The setting that turns the mode on keeps the v1 value:

```
MCP_SDK_GENERATION=v1
```